No pay figure should be made up for a job posting: when a user gives no compensation details, Anthropic's Small Business plugin instructs Claude to leave the pay part out altogether rather than invent a range. When details are supplied, the post states the salary range, any applicable equity, and 3–5 benefits that stand out. The job-post-builder skill's Job Post Structure Guide sets this rule under the heading Compensation + Benefits.